A treasurer moves funds between his company's own wallets many times a day. He wants those movements condensed and matched to the receiving side, while payments to outside parties stay untouched. TRES Finance handles this with a rollup rule, which aggregates repetitive sub-transactions into one entry per day or month, and with its optional field `rollupInternalTransfersOnly`.

The tres-rollup-rules skill in the TRES Finance plugin for Claude Code gives the field's default as false. When it is true, only internal transfers are rolled up, and the rollup is paired with its inflow:

```json
{
  "internalAccountId": 123,
  "assetId": "ethereum_native",
  "platform": "ETHEREUM",
  "balanceFactor": "OUTFLOW",
  "fees": "EXCLUDE",
  "rollupInternalTransfersOnly": true
}
```

Turning the field on has a further effect: the system also sets `mergeWithInflowTx` and `runInternalTransferClassificationOnRollups`. The treasurer may therefore find those two settings in force although his request named only the one flag.